**Handover note for the new owner of our TypeScript Claude client**

The client calls the Messages API with prompt caching, which lets repeated prompt prefixes be reused at lower cost and latency. These are the points you are most likely to be asked about.

*The crash on the old branch.* That branch throws `TypeError: Cannot read properties of undefined (reading 'messages')`. In the TypeScript SDK this error typically shows up after an upgrade or when outdated example code is in use. Caching needs no beta prefix:

```typescript
// Old branch
client.beta.promptCaching.messages.create(/* ... */);

// Main branch
client.messages.create(/* ... */);
```

*Changing providers.* Messages API caching is Available for all models wherever we might move: the Claude API, Claude Platform on AWS, Claude Models on Google Cloud (Anthropic managed), Amazon Bedrock, Amazon Bedrock (bedrock-runtime), Claude Models on Google Cloud (Google managed), and Microsoft Foundry. On the first three of those, caching in Managed Agents is also offered for all models, with status Beta.

*What caching keeps.* For `/v1/messages`, prompt caching is eligible for zero data retention (ZDR), though restrictions apply to Covered Models. Neither our prompts nor Claude's outputs are stored, apart from cases where a model's own data retention requirements apply or where storage is needed to comply with law or combat misuse. Memory holds KV (key-value) cache representations and cryptographic hashes for the cache lifetime, and they are deleted promptly after expiry.

*HIPAA status.* The feature is eligible for HIPAA readiness, and `/v1/messages` is the endpoint to which that applies.